**After a billing problem, a few of my agent's tool calls got denied while others went through. Why the inconsistency?**

Look at the permission policy on the denied calls. A `billing_error` on the primary thread of a Claude Managed Agents session (beta) with async tools stops the turn but doesn't block new calls in general: the agent's open scripts can go on making them. The `auto` permission policy, however, can deny a call because of that error, which would explain a mix of denied and successful calls. Sending a follow-up message doesn't end the scripts after this stop, and the agent can read that message while they are still open. To end them, interrupt the agent.